An ecologist moves between several programs to clean field data, search databases and run analyses. When a co-author asks how a number in the manuscript was produced, she struggles to retrace her path.

The Claude Science app is Anthropic's AI workbench for scientists, and its described features address both troubles. It integrates the tools that researchers commonly use, which speaks to the scattered programs. It produces auditable artifacts, meaning outputs that can be checked, and it traces every step from data wrangling to publication, which speaks to the co-author's question.

The app also runs analyses, searches databases and provides flexible access to computing resources. Anthropic's stated aim is that researchers can spend their time on science.